**Where's the screen in Claude Code where my users browse our approved MCP servers and click install? I can't find it.**

There isn't one. Claude Code has no built-in MCP (Model Context Protocol) server registry that users can browse and install from. If you run an approved catalog, meaning users add servers from your approved list and anything else is blocked, you distribute the list yourself in one of two ways.

The first is to share the approved list, with the `claude mcp add` command for each server, somewhere users will find it, such as an internal wiki.

The second is to distribute the servers as plugins through a managed plugin marketplace. Users can then browse and install them from `/plugin`, which is the option that gives you the browse-and-install experience you were looking for.